**Before and after adding an MCP server for a test run**

Trying out a Model Context Protocol (MCP) server from a desktop host involves one check beforehand and two actions afterward. The check is the app version: it should be the newest release, which new users get at https://claude.ai/download and existing users get by updating. Once the server's entry has been written into `claude_desktop_config.json`, the file is saved and the app is restarted. The host that these steps apply to is Claude for Desktop.